After a wedding-seating planner switches its backend to a Claude 4.7 model, every request comes back with a 400 error. The guest lists and prompts are unchanged, and the only unusual part of the request is `thinking` set to `{"type": "enabled", "budget_tokens": 6000}`, added long ago so that Claude would reason about family feuds before assigning tables.

That setting is extended thinking, a fixed token budget for the reasoning Claude does before it answers. It is a legacy feature and is deprecated. Claude 4.7 and later models do not support `thinking.type: "enabled"` with `budget_tokens`, and they reject any request that carries it with a 400.

The recommended alternative is adaptive thinking. The developer deletes the budget, changes the `thinking` type to `"adaptive"`, and chooses an effort level to control depth and cost.